**Q: What would a sensible per-environment policy look like for a Claude Code hook that guards MCP release tools?**

One sample gate, a PreToolUse script that runs before each `release` call, uses four rules:

- `mcp__deploy-dev__release` is allowed with no approval.
- `mcp__deploy-staging__release` gets an ask, except from the pipeline on main, where it is allowed.
- `mcp__deploy-prod__release` is allowed only when the change system shows the ticket approved for that exact version. Otherwise it is denied.
- Any other release tool is denied until someone adds a rule for it.

The gate depends on the agent having no way to write to the approval records it reads. Because it tells environments apart by MCP server name, which is only a label, the production deployment server should check the change ticket as well.